The Organization section of Claude's new Organization settings menu, for Team and Enterprise plans, collects pages that apply to the whole organization. Among them are Organization and access, Data and privacy, Capabilities, API, and Git providers. Other organization-wide pages are in this section too, so those five names are not a complete list. Each person sees only the ones they had before.